**I jotted some reminders for coworkers under the frontmatter of our `ant apply` deployment file. The agent ignores that part, doesn't it?**

It does not ignore it. When a Claude Managed Agents scheduled deployment (beta) is defined in a deployment file for `ant apply`, the text below the frontmatter becomes the `user.message` initial event. An initial event is what starts the work in each session that the deployment launches on its cron schedule, so your reminders would reach the agent as part of its prompt on every run.

Keep that area for the task you want done, for example "Run the weekly compliance scan.", and move the notes meant for coworkers out of it.